**Session idle with no error event on a macOS Managed Agents worker**

A Claude Managed Agents session that sits idle without any error event may have a self-hosted macOS worker that could not create a memory store's directory and therefore failed the work item. Stores in this Claude API beta mount under `/mnt/memory`, yet the read-only root volume stops `mkdir` from making `/mnt`. The fix takes administrator rights. Put the directory on the data volume, which accepts writes, and have `/mnt` link symbolically to `/System/Volumes/Data/mnt` through an entry in `/etc/synthetic.conf`.